The Freshservice plugin for Claude provides six tools for solution articles and solution categories, as named on its Claude marketplace listing:

- Categories: `fetchSolutionCategories`, `fetchSolutionCategory`
- Articles: `fetchSolutionArticles`, `fetchSolutionArticleSearch`, `createSolutionArticle`, `updateSolutionArticle`

Both category tools have names that begin with fetch. The article group also includes one create tool and one update tool.